`<categories>` tags enclose the list of unsafe content categories in the example batch moderation prompt for Claude. The Python code first puts each category on its own line:

```python
unsafe_category_str = "\n".join(unsafe_categories)
```

That string is then placed in the prompt as follows:

```
Unsafe Categories:
<categories>
{unsafe_category_str}
</categories>
```

The block comes after the prompt's opening instruction, which reads "Determine the messages to moderate, based on the unsafe categories outlined below."